**`session.status_idle` versus `session.thread_status_idle`**

`session.status_idle` and `session.thread_status_idle` are two Claude Managed Agents (beta) event types that serve as exit conditions in Anthropic's Python preview examples. The loop over the session-level stream breaks on `session.status_idle`. The loop over a session thread stream breaks on `session.thread_status_idle`, emitted when that thread's turn completes and the thread goes idle.

```python
# session-level stream
match event.type:
    case "session.status_idle":
        break

# thread stream
match event.type:
    case "session.thread_status_idle":
        break
```

Each `match` sits inside its own `for event in stream` loop.